An operations engineer named Lukas wrote "never touch the deploy scripts" in his project's instruction file and assumed the matter was settled. He needs that action to be impossible, not merely discouraged.

Written instructions can't give him that guarantee. Claude Code treats both CLAUDE.md files (instructions a user writes) and auto memory (notes Claude writes itself) as context. Neither is enforced configuration. To block an action regardless of what Claude decides, Lukas should use a PreToolUse hook instead.

CLAUDE.md remains the right place for guidance, and wording matters there: the more specific and concise the instructions, the more consistently Claude follows them. For example, "Run `npm test` before committing" works better than "Test your changes". Lukas can tighten his guidance in CLAUDE.md and put the hard prohibition in the hook.